# Code Review: A Grader That Checks Every Output as JSON

**Submitted code.** This Python function scores the syntax of code that Claude generates during a Claude API prompt evaluation. The dataset mixes JSON, Python and regex tasks, and its entries carry only a `task` key.

```python
def grade_syntax(output, test_case):
    try:
        json.loads(output)
        return 10
    except json.JSONDecodeError:
        return 0
```

**Comment 1: one parser cannot serve every format.** A valid regex is being judged by JSON rules here. Give each format its own validator. The JSON one keeps `json.loads` and `json.JSONDecodeError` and should call `text.strip()` first. The regex one compiles the text and catches `re.error`.

```python
import json
import re

def validate_json(text):
    try:
        json.loads(text.strip())
        return 10
    except json.JSONDecodeError:
        return 0

def validate_regex(text):
    try:
        re.compile(text.strip())
        return 10
    except re.error:
        return 0
```

Both return 10 for output that parses and 0 for output that does not. Python output needs a matching `validate_python` built on `ast.parse`.

**Comment 2: the dataset does not say what to expect.** The grader can only pick a validator if each test case names its output format. Please add a `format` field:

```json
{
    "task": "Create a Python function to validate an AWS IAM username",
    "format": "python"
}
```

Since these cases come from a dataset generation prompt, put `format` in that prompt's example output structure so it is included without hand editing.

**Comment 3: dispatch on the field.** Have `grade_syntax` read `test_case["format"]`, send `"json"` to `validate_json` and `"python"` to `validate_python`, and let anything else fall through to `validate_regex`. Watch the spelling of the values, because a mistyped one takes the regex path.